**`preflight` after GKE upgrades**

`preflight` is a check for self-hosted Claude Managed Agents sandboxes on Kubernetes. It reads the template as the cluster stores it and dry-run-creates a sandbox, so a changed schema or admission policy makes a check fail. On GKE, run it after every cluster upgrade, because Google upgrades the Agent Sandbox add-on, which provides the sandbox controller there, together with the cluster.